The Claude API code execution tool comes in three current versions, listed here from oldest to newest:

1. `code_execution_20250825`
2. `code_execution_20260120`
3. `code_execution_20260521`

Each version builds on the one before it. All three are accepted by every model that supports the tool. The version string goes in the `type` field of the tool definition:

```json
{"type": "code_execution_20250825", "name": "code_execution"}
```